**The `iss` claim of an AWS STS token**

`iss` is the issuer claim in the identity token that AWS STS signs through `GetWebIdentityToken`. In Claude API Workload Identity Federation (WIF), which exchanges that token for an access token, a mismatch on `iss` is the most common AWS-side cause of a failed exchange. The requirement is strict equality: the AWS account's STS issuer URL, of the form `https://<uuid>.tokens.sts.global.api.aws`, and the `issuer_url` registered with Anthropic must match exactly.